A veterinary clinic owner worries that once a name or photo has been seen, it colors everything read afterward. He asks how applications for a technician role can be judged without that happening.

The hiring-screener skill in Anthropic's small-business plugin uses an anonymization pass, a step before scoring that strips what shouldn't influence the read. Claude is told to remove or set aside name, contact details, photo, address, graduation dates, school names and any personal detail unrelated to the work. It keeps job titles, employers, tenure lengths, described responsibilities, tools and systems, certifications and stated availability.

Scoring runs on the stripped version. The skill's fair-screening reference calls it a small step with a large effect, because the constraint is easier to hold when the information is not on the page. Identity comes back only when the ranking is done and the owner is looking at candidates as people.